`MAX_TOOL_TURNS` caps the tool loop in the `process_query` method of the Rust Model Context Protocol (MCP) tutorial client (2026-07-28). Within that cap, the loop keeps calling tools until Claude's response has no `tool_use` block. On each pass, `text` blocks are added to the final output, `tool_use` blocks are set aside for execution, and other block types are ignored. With no `tool_use` left, the method returns the joined text.

```rust
for _ in 0..MAX_TOOL_TURNS {
    let mut tool_uses = Vec::new();
    for block in &content {
        match block_type(block) {
            "text" => {
                if let Some(text) = block.get("text").and_then(Value::as_str) {
                    final_text.push(text.to_string());
                }
            }
            "tool_use" => tool_uses.push(block.clone()),
            _ => {}
        }
    }

    if tool_uses.is_empty() {
        return Ok(final_text.join("\n"));
    }
```